**Should I keep using my admin token to onboard EFS customers?**

*I signed in with `ant auth login --profile admin --admin` and exported `ANTHROPIC_AUTH_TOKEN` to save my buckets. I assumed I'd use the same session for creating customer profiles.*

Switch credentials first. That admin session served the storage setup for Enterprise Frontier Safeguards (EFS), the beta feature that stores retained prompts and responses in your bucket. Before you onboard your first end customer on Claude Models on Google Cloud (Google managed), clear the variable:

```bash
unset ANTHROPIC_AUTH_TOKEN
```

Also leave the `admin` profile in the `ant` CLI. Then either sign in with the CLI to your default workspace or use another credential for onboarding calls. Onboarding calls are the ones that create an end customer's user profile and check its status.